**`TypeError: Messages.create() got an unexpected keyword argument 'container'`**

The Anthropic Python SDK raises this `TypeError` when `container`, the parameter that loads Claude Skills, is passed to the regular `client.messages.create()`, which doesn't support it. According to the October 2025 Claude Cookbook Skills introduction, the fix is to call `client.beta.messages.create()` and supply the `betas` list. `MODEL` is the model ID, which defaults to `claude-sonnet-4-6` in that notebook.

```python
# Incorrect: regular messages doesn't support container
response = client.messages.create(
    model=MODEL,
    container={"skills": [...]},  # Error!
    messages=[...],
)

# Correct
response = client.beta.messages.create(
    model=MODEL,
    container={"skills": [...]},
    tools=[{"type": "code_execution_20250825", "name": "code_execution"}],
    messages=[...],
    betas=["code-execution-2025-08-25", "files-api-2025-04-14", "skills-2025-10-02"],
)
```